Checking whether a Model Context Protocol (MCP) SDK follows the protocol starts with the messages it produces during a test scenario. The test suite sends this trace to a validator, gets back a compliance report and reports pass or fail. SEP-1730 (created 2025-10-29) calls the method protocol trace validation and requires every SDK to undergo it. The proposal's first version of tiering is simpler: each SDK has an example server, and simplified conformance tests run against it. A separate Conformance Testing RFC carries the details, and SEP-1730 remains a record of the accepted design.